**I administer managed settings, and some of our developers use Claude Code embedded in another platform. I assumed my managed model settings always win. Do they?**

Not on every platform. When a platform embeds Claude Code and sets the `CLAUDE_CODE_PROVIDER_MANAGED_BY_HOST` variable, the host's model configuration takes precedence over managed model settings. A model you chose in managed settings can therefore be overridden by what the host configures.

The allowlist is treated differently. A managed `availableModels` list, which restricts the models users can select, stays in force on such a platform unless the host supplies an allowlist of its own. So with a host that provides none, your restriction on selectable models continues to apply even though the host's model configuration outranks your other model settings.